One misconfiguration in Workload Identity Federation (WIF) for Google Cloud can let unintended service accounts receive federated Anthropic tokens for the Claude API. The exposure is not limited to the developer's own project, because arbitrary service accounts in every Google Cloud project can satisfy the rule. It comes from wildcard matching on the token's subject, which for Google is an opaque number that lacks any stable prefix. The setting responsible is a `subject_prefix` with a trailing `*` in the Anthropic federation rule. Replacing it with an exact numeric value in `claims.sub` is the safe configuration.